**Where past conversations live in Claude Desktop on 3P**

A user's earlier conversations cannot be looked up in a server-side index, because there isn't one, and they are not synced to any server. That is how Chat history works in Claude Desktop on third-party (3P): it is stored locally, on the device of the person chatting. Local storage does not mean the content never leaves the machine. The configured inference provider runs each Chat conversation and receives it, including the material Claude has read along the way.